**`input_tokens` on `claude_code.api_request`**

`input_tokens` on Claude Code's OpenTelemetry event `claude_code.api_request` is the number of input tokens, excluding any tokens read from or written to the prompt cache. Cached tokens have their own attributes on the same event: `cache_read_tokens` counts tokens read from cache, and `cache_creation_tokens` counts tokens used for cache creation. The number of output tokens is in `output_tokens`.